One clause in a new rule has a manufacturing company's operations director stuck. Read one way, it covers her warehouses, and read another way, it doesn't. She hopes the comparison that the legal team is running will settle the question so that she can plan her quarter.

It won't give a final ruling. The team is using the policy-diff skill from the regulatory-legal plugin in Anthropic's claude-for-legal repository, which compares a regulatory change against a company's indexed policies. The skill does not definitively interpret ambiguous regulatory text. Its instruction to Claude reads: "If the reg could be read two ways, say so and flag for counsel."

The director should therefore expect the output to state that the clause is ambiguous and to mark it for counsel. This matches how the plugin describes all its outputs: drafts for attorney review, which a lawyer reviews, verifies and decides on.